# Troubleshooting: Claude API federation rules that fail

Federation rules let an external OIDC identity obtain Anthropic OAuth access tokens. Problems appear at two moments: when the rule is created with the beta endpoint `POST /v1/organizations/federation_rules`, and later at token exchange, when a token is minted through the rule.

## Creation returns 400

Check the references first. Both the issuer in `issuer_id` and the service account in `target` have to exist already, and in the same organization as the rule. The endpoint also validates the workspace reference, so check `workspace_id` as well.

Next, look for `attributes`. This parameter maps names to CEL expressions (`{name: expr}`) that would extract values from claims, but it is not supported yet. Any non-empty value causes a 400. Remove it; the field is always null on returned rules.

## Creation returns 409

Another rule in the organization already has this `name`. Choose a different slug, using only lowercase letters, digits and hyphens, 1 to 255 characters long.

## Creation succeeded, but token exchange is rejected

One cause is workspace membership, which nothing checks at creation time. Each exchange resolves one enabled workspace and is rejected if the target service account is not a member there. The account is implicitly a member of the default workspace, so that workspace is not affected. Rules that carry only the legacy `workspace_id` binding do not enforce the membership check.

Archiving is a second cause. A rule whose `archived_at` is set rejects token exchange. Its `archived_by_actor_id` field gives the tagged `user_` or `svac_` ID of the actor that archived it, while `created_by_actor_id` and `updated_by_actor_id` identify the creator and the last editor in the same format.